**Code review: an admin tool built on the Anthropic Go SDK's beta organization methods**

The change under review uses anthropic-sdk-go to decide spend limit increase requests and to edit the membership of RBAC (role-based access control) groups.

```go
var res *anthropic.BetaSpendLimitIncreaseRequest
if ok {
	res, err = client.Beta.Organization.SpendLimits.IncreaseRequests.Approve(ctx, reqID, approveBody)
} else {
	res, err = client.Beta.Organization.SpendLimits.IncreaseRequests.Deny(ctx, reqID, denyBody)
}

_, err = client.Beta.Organization.RBACGroups.Members.Add(ctx, groupID, addBody)
_, err = client.Beta.Organization.RBACGroups.Members.Remove(ctx, groupID, removeBody)
```

**The shared `res` variable does not compile.** The `Deny` branch is correct: that method posts to /v1/organizations/spend_limit_increase_requests/{spend_limit_increase_request_id}/deny and returns `*anthropic.BetaSpendLimitIncreaseRequest`. `Approve` posts to the matching `/approve` path but returns `*anthropic.BetaOrganizationSpendLimitIncreaseRequestApproveResponse`, so it needs its own variable. The bodies are separate types too, `anthropic.BetaOrganizationSpendLimitIncreaseRequestApproveParams` and `anthropic.BetaOrganizationSpendLimitIncreaseRequestDenyParams`.

**The `Add` call is right.** It takes `rbacGroupID` and an `anthropic.BetaOrganizationRBACGroupMemberAddParams` body, sends POST /v1/organizations/rbac_groups/{rbac_group_id}/members, and returns `*anthropic.BetaRBACGroupMember`. `Members.List` also takes the group ID and sends a GET to that path, returning a `*pagination.PageCursor[anthropic.BetaRBACGroupMember]` that the tool could use to show the membership.

**The `Remove` call passes the wrong ID.** Its positional string is `userID`, not the group ID, and the compiler cannot catch the mix-up because both are plain strings. The corrected call is:

```go
removed, err := client.Beta.Organization.RBACGroups.Members.Remove(ctx, userID, removeBody)
```

Here `removeBody` is an `anthropic.BetaOrganizationRBACGroupMemberRemoveParams`, the request is DELETE /v1/organizations/rbac_groups/{rbac_group_id}/members/{user_id}, and `removed` is a `*anthropic.BetaDeletedRBACGroupMember`.